**Porting note: one Claude Managed Agents definition across SDK languages**

A team keeps this agent as a Python dict and needs it in other languages. It mixes two permission policies: `auto`, where the server evaluates each call, and `always_ask`, where a call waits for approval.

```python
agent = {
    "name": "Ops Agent",
    "model": "claude-opus-5-6",
    "mcp_servers": [{"type": "url", "name": "github", "url": "https://mcp.example.com/github"}],
    "tools": [
        {
            "type": "agent_toolset_20260401",
            "default_config": {"permission_policy": {"type": "auto"}},
            "configs": [
                {"name": "bash", "permission_policy": {"type": "always_ask"}},
                {"name": "web_fetch", "enabled": False},
                {"name": "web_search", "enabled": False},
            ],
        },
        {
            "type": "mcp_toolset",
            "mcp_server_name": "github",
            "default_config": {"permission_policy": {"type": "auto"}},
        },
    ],
}
```

**TypeScript and Ruby** take the same shape, as an object literal and a hash. Python and TypeScript type-check `{"type": "auto"}` only from the release that adds it; the wire API accepts it either way.

**Go, Java, PHP and C#** express the policy through a dedicated type, available from these releases:

- C# 12.48.0+: `PermissionPolicy = new BetaManagedAgentsAutoPolicy()`
- PHP 0.48.0+: `permissionPolicy: BetaManagedAgentsAutoPolicy::with()`
- Java 2.63.0+: `.permissionPolicy(BetaManagedAgentsAutoPolicy.builder().build())`
- Go 1.72.0+: `OfAuto: &anthropic.BetaManagedAgentsAutoPolicyParam{}`, an arm of the `PermissionPolicy` union

Below those versions, the options are an upgrade or a request built via cURL or `ant`.

**What every port must preserve.** The `bash` override stays on `always_ask` even though the toolset default is `auto`, both web tools stay disabled, and `mcp_server_name` matches the `name` declared in `mcp_servers`. The `auto` setting on the `github` toolset deserves a fresh look during the port: it replaces the MCP default of `always_ask` and lets calls to a third-party service run with no one reviewing them.